Sofia maintains her company's internal wrapper library for Claude Enterprise administration. She is adding a function that makes a new group, and she needs two things: the place in the Claude API reference where the call is described, and a sensible name for the function's return type.

The call is Create RBAC Group, `POST /v1/organizations/rbac_groups`, where RBAC stands for role-based access control. It sits in the beta organization part of the Claude API reference, at https://platform.claude.com/docs/en/api/beta/organization/rbac_groups/create. The endpoint returns a `BetaRBACGroup` object, which describes the group just created.

Sofia can name her wrapper's type after `BetaRBACGroup` so that colleagues can match it to the reference. Her function's comments should note that the endpoint is listed under beta and that only Claude Enterprise organizations can use it.